**Can someone give me a curl command for testing a telemetry destination on the Claude API? Not sure what to put in the body.**

Nothing goes in the body. It is an empty POST to `api.anthropic.com`, sent with `Content-Length: 0` and your API key as a bearer token:

```bash
curl https://api.anthropic.com/v1/organizations/telemetry_destinations/$DESTINATION_ID/test \
    -X POST \
    -H 'Content-Length: 0' \
    -H 'anthropic-version: 2026-10-21' \
    -H "Authorization: Bearer $ANTHROPIC_API_KEY"
```

Set `DESTINATION_ID` to the destination's ID, which starts with `tdst_`, and `ANTHROPIC_API_KEY` to your key. The call sends one test span to the destination. It returns 200 whether or not the span was delivered, so check `result.type` for `success` or `failure`.